**Q: First week with the Zoom Meeting SDK for Linux, and there are a lot of examples. A teammate told me SkeletonExample is the one to open first. Did I hear that correctly?**

A: Yes. The Linux Meeting SDK guide in the Zoom plugin for Claude describes SkeletonExample as a minimal join-meeting example and marks it as the place to start. At the other end of the range is AllInOneExample, which the guide lists as the complete demo with all features. Two other examples each cover a single meeting feature: ChatExample shows in-meeting chat functionality, and BreakoutExample shows breakout room management.